**Context used by `/update-config`**

`/update-config` became much lighter on context in Claude Code 2.1.359, released January 5, 2027. In the desktop app and in VS Code, the command dropped to about 14,000 tokens of context, where it had used 120,000 before. The reduction was reported for those two surfaces, the desktop app and VS Code.